**One team's image log: a forward proxy, a private registry, and the MCP tunnel stack**

This example follows a team that runs the Claude Enterprise MCP tunnel stack behind a forward proxy and pulls from its own registry. The team built images that contain the forward proxy's certificate authority (CA), using the five-step procedure "Add the forward proxy's CA to the images", which includes pinning the digests. To keep those images current, the team repeats those five steps and nothing else from the forward proxy setup.

**Entry 1, first deployment.** We verified the release at the public addresses, then copied it by digest with `crane copy` so that the digests survived, and only then pointed the deployment at our registry.

**Entry 2, a new release is out.** Two jobs came before the upgrade. We copied the new images into our registry. We also ran the five steps on the new release, because the upgrade would otherwise have left our earlier pinned digests in place.

**Entry 3, the network group announces a new forward proxy CA.** Before the switch, we placed the current certificate and the incoming one together in `forward-proxy-ca.crt`, built, pinned the digests, and applied the change to the running install. No other occasion puts two CAs in that file.

**Entry 4, the switch is complete.** We reduced the file to the new certificate, then built, pinned, and applied once more.

Entries 2, 3, and 4 are the three occasions for a rebuild: ahead of every upgrade, ahead of a forward proxy CA change, and after that change.